# Letting the deploy bot into the team's space

Tomás leads a game studio's tools team. He has created a machine identity for the deploy pipeline, and now it needs developer access to the area of the organization where his team's API keys and limits live.

That area is a workspace, and the identity is a service account, a non-human organization member that holds workspace roles as a person does. The Claude Admin API grants the role through the Python SDK (`anthropic>=1.1.0`):

```python
grant = client.beta.organization.service_accounts.workspaces.add(
    service_account.id,
    workspace_id=workspace.id,
    workspace_role="workspace_developer",
)
print(grant.workspace_role)
```

The service account ID goes first, followed by the workspace and the role as keyword arguments. Service account endpoints require an `org:admin` OAuth token and reject Admin API keys. If Tomás created the account only seconds earlier, this call can briefly return 404, so he should catch `anthropic.NotFoundError`, wait, and retry.